**Describing an expiring access token to Claude Managed Agents (Ruby)**

An OAuth access token for Slack's MCP server comes with an expiry time and refresh details. To record all of it in a vault (the beta Managed Agents store for MCP credentials), put the server address `"https://mcp.slack.com/mcp"` in `mcp_server_url`, the token in `access_token`, a timestamp like `"2026-04-15T00:00:00Z"` in `expires_at`, and the refresh details in a nested `refresh` hash. The type value for this shape is `"mcp_oauth"`.

```ruby
client.beta.vaults.credentials.create(
  vault.id,
  display_name: "Alice's Slack",
  auth: {
    type: "mcp_oauth",
    mcp_server_url: "https://mcp.slack.com/mcp",
    access_token: "xoxp-...",
    expires_at: "2026-04-15T00:00:00Z",
    refresh: refresh_settings # nested hash
  }
)
```